**Frontier tier cost in one measured Claude migration**

The frontier tier, meaning the Claude model tier that sits above the default top row of a model × effort grid, cost about 7× as much as the eventual winner in one measured migration. The winner was the model and effort pairing that the cost search finally selected. This is a single migration's result, useful for anticipating the shape of an outcome, and it should be re-measured on the app's own eval. It is one of the observations behind treating that tier as a quality probe.